The custom-connector skill belongs to Claude for Manufacturing, an Anthropic plugin in the claude-plugins-official repository on GitHub. Its reference file `credentials-and-failure-modes.md` covers how to handle credentials and how connectors break. The file's first rule tells Claude to give a connector the narrowest scope that does the job. In practice, access is read-only unless a write is genuinely required and has been approved. That approval must be for a stated, current need, and the argument that write access "might be useful later" does not meet the bar.